**How to capture conversations that exercise the preserved-thinking check**

Preserved thinking on the Claude API binds each `thinking` block to the conversation before it, and edits to earlier turns invalidate later blocks. To learn whether your harness makes such edits, you capture its requests and replay them with `drop_block_probe.py`. The replay is informative only when the captured assistant turns contain verifiable thinking.

**1. Capture on the model you will run.** A model lacking preserved thinking mints blocks with no conversation record in them, and a replay of those blocks can never show a prefix break. Verify the capture against the model ids that the probe prints.

**2. Give the model a reason to think.** Use tasks that require reasoning, or raise `output_config.effort` while capturing; on Claude Fable 5.2 the value to use is `"max"`. Short exchanges are a poor basis: Claude Fable 5.1 at default effort frequently replies to a short turn with no thinking block, and a whole slice of such turns can be empty of thinking.

**3. Change nothing else.** Apart from the tasks or the effort setting, the requests should be exactly what production sends.

**4. Count thinking blocks before replaying.** A dry run validates the capture, sends nothing, and prints how many thinking blocks would be replayed:

```text
python3 shared/preserved-thinking-migration/drop_block_probe.py captures/ --dry-run
```

**5. Replay.** Once the count shows thinking on most turns, run the billed `drop_block` replay:

```text
python3 shared/preserved-thinking-migration/drop_block_probe.py captures/ --yes --json probe.json
```